The Claude Code terminal CLI is the full-featured command-line version of Claude Code. From the terminal, it edits files, runs commands, and manages an entire project. The recommended way to install it is the native install, which means opening a terminal and running the install command for your operating system. Native installations update themselves automatically in the background, so they stay on the latest version.